Suppose one request deletes a skill along with 1,200 of its versions. The `claude_skill_deleted` activity in the Claude Compliance API feed (`GET /v1/compliance/activities`) would report the full count of 1,200 but name only the newest 1000 version IDs. The exact total lives in `versions_deleted`, and the capped ID list lives in `deleted_version_ids`. Comparing the two reveals truncation: a count above the array's length means some removed versions are not listed.